**Commands running unsandboxed on a remote host**

Shell commands in a Claude Desktop SSH remote session can run with no sandbox even though the organization has limited network access and folders. This happens when the host is missing Claude Code's sandbox dependencies and the administrator doesn't refuse sessions on such hosts. The sandbox in question, covering both network and filesystem, comes from two keys: `allowedWorkspaceFolders` and `allowedEgressHosts`. The second of these is delivered to the host as Claude Code managed settings.